**Starting a Project in Claude Code: `/init` and CLAUDE.md**

Claude Code is meant to be used the way you would work with another engineer on your team. Writing code is part of its job, but it is designed to take part in every phase of a software project, from initial setup through deployment and support. A new engineer needs to learn the codebase before contributing, and Claude Code has a command for that purpose.

The command is `/init`, and it is the first thing to run when you begin using Claude Code on a project. It tells Claude to scan the entire codebase and work out four things: how the project is structured, what it depends on, what coding style it uses, and what its architecture looks like. Claude writes a summary of its findings to a file named CLAUDE.md.

The generated file holds practical material: build commands, coding guidelines, and project-specific patterns that Claude should follow. If some areas of the codebase matter more than others, you can add special directions when you run `/init` so that Claude focuses on them.

CLAUDE.md matters because of what happens afterward. Claude Code includes the file as context in all future conversations automatically, so you do not have to attach it or restate its contents. This is how Claude remembers the important details of your project from one conversation to the next.

The setup reflects a general rule for the tool. Claude Code acts as an effort multiplier, and its results improve with the amount of context and structure you supply. Running `/init` supplies the first layer of that context before you ask for any feature.